**Which models and session types get the EndConversation tool in the Claude Code CLI? I use the JetBrains plugin.**

EndConversation, the tool Claude uses to end a session, appears in the CLI only when several conditions all hold. The session's model must be Claude Opus 4.8, Claude Sonnet 5, Claude Fable 5, or a later version of one of those families. The session must be an interactive terminal session, which includes a `claude` session in an IDE's integrated terminal. The JetBrains plugin runs it that way, so your setup meets that condition. The session must not be started with `--bare`, since bare mode loads only shell and file tools. The provider matters too: the tool is unavailable on Amazon Bedrock, Claude Platform on AWS, Google Cloud's Agent Platform, Microsoft Foundry, and cloud gateway sign-ins.